Two additions to a prompt help when a plan from Claude Opus 5.6 has to include timing: a direct request for a timeline, and a statement of who will do the work. Naming the people matters because this model, which the API informs of its approximate writing speed, usually assumes in its estimates that it performs the task. Asking matters because its plans might otherwise omit timelines and waiting periods, such as those that a rollout involves.